**New to Claude Platform: must workspaces and agents be created by hand?**

*I'd like our service accounts and agent definitions reviewed in pull requests like any other config. What can do that, and where do I get it?*

The Terraform provider does this. Anthropic launched it in beta on December 3, 2026, for managing Claude Platform resources as code. You install it from the Terraform Registry, where its source address is `anthropics/anthropic`.

It handles two groups of resources. The organization group includes workspaces, service accounts, Workload Identity Federation issuers, and federation rules. The Claude Managed Agents group includes agents, environments, vaults, and skills. Both your service accounts and your agents are therefore covered, and those lists are examples of each group, not full inventories.